**Trying a second plot twist from the same scene**

An interactive-fiction app lets readers tap an earlier scene and choose differently. The developer stored every response `id` and assumed that any of them could be a branch point. Reusing an old one returns a 400.

With message threads, a beta of the Claude API's Messages API (header `message-threads-2026-08-12`) in which later turns send only new messages, a response `id` can be continued exactly once. A second attempt gets `error_code` `thread_already_continued`. To move the story forward, point at the thread's newest response:

```json
"thread": {"type": "continue", "previous_message_id": "<latest response id>"}
```

A branch needs its own thread: a create request carrying `system`, `tools` and the conversation cut back to the chosen scene. If the error appears because the client never received the newest response, replay the full conversation in a new create request.